Asking for a single issue by its key is enough to try out Claude's access to Jira on Atlassian Cloud. Start a fresh thread in a channel that has the connector turned on, mention Claude, and name both the issue and the service:

```text
@Claude can you read PROJ-123 from Jira?
```

`PROJ-123` stands in for a real issue key. This message is the sample check for the Jira & Confluence connector in Claude Tag, run after an admin has added the connector.